The host `mcp.blockworks.com` is the address given in the Claude plugin marketplace for the connection that comes with a crypto research and market data plugin. The listing's wording for it is "Connects to mcp.blockworks.com". The component that makes this connection is called simply Blockworks, the same name as the Blockworks plugin that contains it, where it sits alongside `crypto-research`, `/research` and `crypto-analyst`.